The head of corporate development at a software company is weighing a purchase of a smaller rival. The board will ask how the deal is funded, what the combined numbers look like, and what changes if the price rises or the expected savings fall short.

The `/merger-model [deal]` command in the Investment Banking Plugin, from Anthropic's `anthropics/financial-services` repository, addresses those questions. The deal is described in plain words after the command:

```
/merger-model Acquirer acquiring Target
```

He substitutes the two company names. The command generates an accretion/dilution M&A analysis. It includes sources and uses, which speaks to funding, and pro forma financials for the combined picture. It also includes sensitivity on purchase price and synergies, which covers the board's what-if questions. The repository cautions that none of its contents is investment advice and that outputs are staged for human sign-off.